A plugin author named Tomás knows that his process needs more than a single prompt, but he can't tell what shape to give it. Should one command walk through everything, should several commands hand work along, or should the command decide as it goes?

The `advanced-workflows.md` reference of the command-development skill (plugin-dev plugin, Anthropic's `claude-plugins-official` repository) gives him named options for Claude Code slash commands. It presents three multi-step command patterns:

- **Sequential workflow:** guides the user through a multi-step process.
- **State-carrying workflow:** maintains state between invocations.
- **Conditional workflow branching:** adapts based on conditions.

Among its command composition patterns are command chaining, where commands are designed to work together, and the pipeline pattern, where a command processes output from previous commands. If Tomás's process spans several invocations, the state-carrying pattern is the one that fits.